**Building a cost dashboard. Can I skip compaction requests that returned no summary?**

Count them. On the Claude API, an on-demand compaction request (beta, `compact-2026-09-04` header) that ends without a summary is billed all the same, and the summarization call is reported in `usage.iterations`. When no call could be made at all, the usage reported there is zero.

Read `usage.iterations` and not the top-level `input_tokens` and `output_tokens`, which are zero on a compaction response because no reply was generated.

It also helps to log `stop_reason` next to the cost. On these empty responses it is the reason the summarization call itself ended with, for example `"max_tokens"` when the summary was cut off or `"tool_use"` when the model called a tool.